**A resumed Claude Code session fails on every turn with a 400**

If each turn of a resumed session is rejected and Claude Code is older than v2.1.246, the saved history may hold unsupported tool content. Older releases don't remove it: they replayed the tool use and its result to the Anthropic API, which refused the request each time. Updating with `claude update` and resuming the session once more is the fix. You can recognize the case by an error such as `messages.1.content.0.server_tool_use.name: Input should be 'web_search', 'web_fetch', ...`.